**A reference document as validator in Agent Skills**

The "validator" in an Agent Skill's feedback loop on Claude Platform can be a reference document when the Skill has no code. Claude does the check by reading and comparing. In this example, the bundled style guide `STYLE_GUIDE.md` plays that role:

```markdown
## Content review process

1. Draft your content following the guidelines in STYLE_GUIDE.md
2. Review against the checklist:
   - Check terminology consistency
   - Verify examples follow the standard format
   - Confirm all required sections are present
3. If issues found:
   - Note each issue with specific section reference
   - Revise the content
   - Review the checklist again
4. Only proceed when all requirements are met
5. Finalize and save the document
```